# Blocking by classification without receiving the file

A small IT team at a publishing house runs its upload gate on a modest server. The team only wants to refuse manuscripts carrying one Purview classification, yet it plans to ingest and parse every document to find it.

That parsing is unnecessary with Inference hooks, the Claude Enterprise feature that asks an AI security server for allow or deny verdicts. In the file frames sent by file checks (beta), `sensitivity_labels` is independent of whether `content` holds the file. With **Send file content** off, a frame can still report labels as `found` alongside this:

```json
{
  "type": "not_sent",
  "reason": "not_enabled"
}
```

The server can compare each `label_id` with its list and answer from labels alone. Whenever `content` is `not_sent`, the decision comes from the rest of the frame under the organization's own policy. A label is text inside the file, so anyone who can edit the file can alter it.